**We swapped in a new KMS key for one region and it's still pending. Which key is Claude on Google Cloud's Agent Platform using there right now?**

Check `effective_external_key_id` in that region's entry under `cmek.status`. In Google-managed project data controls (Claude API beta), every region status for the customer-managed encryption key control carries this field, which holds the ID (`ekey_...`) of the External Key that the region applies at the moment.

While your replacement is `pending` or `failed`, the field shows the previous key. It is `null` when the region applies no key at all. By contrast, `external_key_ids` shows the key configured for each region, so during a replacement the two values can differ.